**Checking where a federation rule is enabled**

A Claude API federation rule can be enabled for every workspace in the organization, for a list of workspaces, or through a single legacy binding. The `FederationRule` response from Update Federation Rule has a field for each case: the boolean `applies_to_all_workspaces`, which also covers workspaces created later, the string array `workspace_ids`, and the single string `workspace_id`. Sending `workspace_id` in an update is rejected with 400 when the rule is enabled for more than one workspace; the `/federation_rules/{federation_rule_id}/workspaces` sub-resource handles that case.